Two versions of a museum's audio-guide scriptwriter exist: the one curators approved for the current exhibition and a newer draft. The developer keeps a duplicate assistant just to freeze the approved wording.

The copy is unnecessary in Claude Managed Agents (beta, header `anthropic-beta: managed-agents-2026-04-01`), because agents have versions and the CreateSession body can choose among them. What matters is the shape of the `agent` field. A plain ID string such as `"agent_abc123"` is shorthand for that agent's latest version, which here would be the draft. An object with `type`, `id` and `version` selects one particular version:

```json
{
  "agent": { "type": "agent", "id": "agent_abc123", "version": 4 },
  "environment_id": "env_abc123"
}
```

Exhibition sessions send the object, and curators trying out the draft send the bare string. To see which versions exist, Python and TypeScript code can call `client.beta.agents.versions.list`.